**Q: I've read about FutureHouse's literature agents, but my bottleneck is lab data. Did they say where they were heading next?**

At the time of Anthropic's case study on FutureHouse, the nonprofit was expanding beyond literature analysis toward integrated scientific workflows. Skarlinski of FutureHouse said, "Our next frontier is taking experimental data as it's generated and analyzing it as part of the agentic loop." The vision included automating code generation, data visualization and hypothesis refinement based on experimental results. That expansion requires advanced multimodal AI capabilities, especially for understanding scientific graphs and processing experimental data. FutureHouse also planned then to make its platform publicly accessible, with usage limits for individual researchers.